# Before and After: Two Request Bodies in One Claude Tool Exchange

Tool use on the Claude Messages API takes two requests in Anthropic's cURL weather example. The first offers a tool and asks a question. The second is sent after Claude has replied with a `tool_use` block, which is its request to run the tool, and it carries the answer.

The opening body is this:

```json
{
  "model": "claude-opus-5-6",
  "max_tokens": 16000,
  "tools": [{
    "name": "get_weather",
    "description": "Get current weather for a location",
    "input_schema": {
      "type": "object",
      "properties": {
        "location": {"type": "string", "description": "City name"}
      },
      "required": ["location"]
    }
  }],
  "messages": [{"role": "user", "content": "What is the weather in Paris?"}]
}
```

Compared field by field, the follow-up body leaves three of the four keys untouched. It still names `claude-opus-5-6`, still allows 16000 tokens, and repeats the full `get_weather` definition. The whole difference is in `messages`, which grows from one turn to three:

```json
"messages": [
  {"role": "user", "content": "What is the weather in Paris?"},
  {"role": "assistant", "content": [
    {"type": "text", "text": "Let me check the weather."},
    {"type": "tool_use", "id": "toolu_abc123", "name": "get_weather", "input": {"location": "Paris"}}
  ]},
  {"role": "user", "content": [
    {"type": "tool_result", "tool_use_id": "toolu_abc123", "content": "72°F and sunny"}
  ]}
]
```

The roles run user, assistant, user. The question stays a plain string, while both new turns use content arrays. Claude's turn holds a `text` block first and the `tool_use` block second.

The last turn holds the `tool_result` block, which travels under `"role": "user"`. Its `content` is what the tool produced, and its `tool_use_id` repeats `toolu_abc123`, the `id` of the call being answered.